The Advanced tier of Anthropic's guide "Zero Trust for AI Agents," the highest of its three capability tiers, calls for hardware-backed identity with attestation to verify agent identity. Agent credentials are stored in hardware security modules (HSMs) or trusted platform modules (TPMs). Remote attestation is implemented to verify an agent's integrity before access is granted. Confidential computing enclaves are used for sensitive operations.